Keeping a session's scheduled tasks from running again after a resume is what 'Exit and stop tasks' does from Claude Code 2.1.329 onward, since it ends them; the exception is exiting while Claude is responding. Users upgrading to that release should also expect to schedule most older saved tasks again when they start a new signed-in session. Tasks from earlier versions do still run when their own session is reopened with `--resume`.